Tomasz, a site reliability engineer at a retailer, was told the proxy "supports caching", but he wants evidence before two hundred colleagues install the desktop app. He has been timing replies with a stopwatch, which proves little.

The usage fields give a direct answer. For Claude Desktop on 3P (third-party), Tomasz reads the usage fields that the LLM gateway, the proxy between the app and the model provider, returns or logs for Claude Desktop traffic. The field to watch is `cache_read_input_tokens`. After the first request of a session, it should be well above zero on most requests, which shows that the gateway preserves prompt caching. If the value is zero on every request, he should review the gateway's request transformation and caching settings. The first request of a session is not the one to judge by, so he looks at later turns.